**Q: I'm new to Rill. Which parts of the Claude plugin help with laying out a project, and which help with loading data a piece at a time?**

Two of the Rill plugin's eight skills handle those needs. For laying out a project in the Rill business intelligence platform, the relevant skill is `rill-development`, which covers project structure and development patterns. For loading data in pieces, it is `rill-model`, which covers data models with incremental and partitioned loading. The plugin's listing in the Claude marketplace offers a sample prompt for incremental loading: "Add an incremental model that ingests data from S3". Models are one of the resource types from which Rill projects are built.